Nobody at a small animation studio has ever issued a certificate. The pipeline developer is linking the render-queue MCP server to claude.ai and has started drafting OpenSSL commands by hand, unsure what Anthropic's side will accept.

In a Claude Enterprise MCP tunnel, the stack's proxy, `mcp-proxy`, needs a server certificate from a certificate authority (CA) that the tunnel trusts. The developer doesn't have to make these by hand. The stack's setup component can create both the CA and the server certificate, and it can add the CA to the tunnel through the tunnel certificate API, which is in beta.

Adding the CA this way takes a setup token from an Owner, so the developer tells the Owner that one is needed. With this option the CA key is in the deployment, and it is the choice when neither of the two "your own certificates" options fits.